Mei, an administrator at a game studio, was tidying configuration and deleted a sandbox workspace from the list attached to the studio's tracing backend. She assumed this would cut the sandbox off. Afterwards, traces from the sandbox began showing up in the backend.

Her telemetry destination on the Claude API uses an `exclude` list, which names the workspaces kept away from the destination. With the beta Remove a Telemetry Destination Workspace endpoint, taking a workspace off an `exclude` list makes its spans start going to the destination. Removal there begins the export rather than ending it.

```
DELETE /v1/organizations/telemetry_destinations/{destination_id}/workspaces/{workspace_id}
```

The call stops spans only when the list is of the `include` kind. On an `exclude` list, Mei should use it when she wants a held-back workspace to begin sending its spans.